**Q: Am I right that the Claude Startups API credit shows up once you're approved, with no waiting period, and that you only get it once?**

Yes on both points. Anthropic's October 6, 2026 description of Claude Startups, its program for founders building companies on Claude, lists a one-time API credit of $1,000 that is available as soon as a company is approved. The stated purpose is to let members start right away by wiring up the API, testing a few ideas, and running early evals (evaluations). The credit does not recur, and it is subject to Anthropic's Supplemental Credit Terms. It makes up $1,000 of the up to $7,000 in Claude products and credits that members can get.